**Q: I've set up plenty of LTI tools, and I assumed the redirect address and the target link for Claude would be two separate URLs. What should each one be?**

For the Claude LTI, the LTI 1.3 integration between Claude for Education and Canvas LMS, they are a single URL used twice. In the Claude LTI Developer Key form in Canvas (Admin -> Developer Keys -> "+ Developer Key" -> "+ LTI Key"), fill in both fields as follows:

```
Redirect URIs:    https://claude.ai/lti/launch
Target Link URI:  https://claude.ai/lti/launch
```

Note that this launch address has no `/api/` in its path, unlike the login and key URLs that go in other fields of the same form.